Someone who wants Claude to work with intelligence on private companies can find a PrivCo offering in the Claude marketplace. It supplies 17 tools built on MCP, the Model Context Protocol, and it does not leave Claude to guess how they work: a bundled skill explains what the tools' filters mean and which workflows to follow. This combination of 17 tools and one skill is the plugin named PrivCo Data.